A link to a finished portfolio report is meant for the advisor, who should receive it with a description of what the report is and which period it spans. Claude is forbidden from fetching that link to pull numbers out of the report, and generating a report is not to be counted as having read what is in it. These limits are written in `partials/rules/report-only-systems.md`, which Anthropic's Claude for Financial Advisors plugin uses for portfolio systems whose tools run reports but supply no structured holdings.